**`cleanupPeriodDays` and `retention_sweep` in Claude Code**

`cleanupPeriodDays` is the setting that controls local transcript retention in Claude Code. Placing it in managed settings gives every machine the same retention period. `retention_sweep` is the OpenTelemetry event to collect when checking that machines run the sweep, which deletes files past the retention period, with the managed value. The sweep doesn't cover every path, so some local data remains on the machine until you delete it.